**Already on `BetaToolRunner`. Two new requirements: sign-off on some tool calls, and checks on each message. Options?**

Both fit inside the runner you have. The tool runner in Anthropic's Go SDK (beta) calls a handler, the Go function you supplied when creating the tool, whenever that tool is requested. Put the approval gate in that handler, so the decision is made before the tool does its real work.

For the checks, stop calling `RunToCompletion()` and step through the run instead. `NextMessage()` advances one step at a time, and `All()` is an iterator over the conversation's messages. Either way you read each message and can inspect or validate it. The runner's public `Params` field also lets you adjust the next request. In a project with no runner yet, human approval is one of the standard reasons to write a manual loop.